# Post-mortem exercise: the telemetry change that used the wrong credential

This fictional incident illustrates how Anthropic's SDKs and the `ant` CLI pick a credential for the Admin API, the API that manages an organization.

## What happened

An engineer at a Console organization needed to delete an old telemetry destination. His shell profile had long exported an Admin API key (`sk-ant-admin...`, created by an organization admin in the Claude Console) as `ANTHROPIC_API_KEY`. Knowing that the deletion needed OAuth, he also exported an `org:admin` token as `ANTHROPIC_AUTH_TOKEN`. Listing members succeeded. The deletion was refused.

## Why

1. The default SDK client and the CLI read both variables automatically, and when both are set they use the API key. The token was never sent.
2. Listing members worked because most Admin API endpoints accept an API key: either an Admin API key or an organization-scoped API key linked to a user or service account. That success hid the problem.
3. Requests that create, change or delete a telemetry destination require an `org:admin` OAuth token. The endpoints for service accounts, federation issuers and federation rules likewise reject API keys.

## Fix

```bash
unset ANTHROPIC_API_KEY
```

With only `ANTHROPIC_AUTH_TOKEN` left, the client sent the token as `authorization: Bearer` and the deletion went through.

## A proposal that was rejected

A reviewer suggested retiring the Admin API key altogether, as an `org:admin` token covers nearly all Admin API endpoints of a Console organization, the OAuth-only ones included. The team kept the key because another job reads the Compliance API's Activity Feed, which the token does not cover and which takes an Admin API key. That job now runs in its own shell, and `ANTHROPIC_API_KEY` stays unset wherever the bearer token is meant to be used.